Yuki wrote a fixed list of tool connections for her team's Claude Code installs and dropped the file into a folder in each user's home directory. Developers restarted, and their personal servers loaded exactly as before.

Claude Code looks for `managed-mcp.json`, the administrator's file for deploying a fixed set of MCP servers, at a system path that depends on the platform:

- macOS: `/Library/Application Support/ClaudeCode/managed-mcp.json`
- Linux and WSL: `/etc/claude-code/managed-mcp.json`
- Windows: `C:\Program Files\ClaudeCode\managed-mcp.json`

Yuki's team includes Windows users who work inside WSL, and WSL shares the Linux location, `/etc/claude-code/managed-mcp.json`. Writing to these paths takes administrator privileges. Once the file sits in the right place, users lose the servers from `.mcp.json`, `~/.claude.json` and plugins at their next launch.